**Decision guide: matching a finance task to a Rillet capability**

Rillet is an agentic ERP (enterprise resource planning system) powered by Claude. Its Claude Marketplace listing describes several ways of using AI agents, and each suits a different kind of task. The capabilities below are as the listing states them.

**If the task is part of closing the books,** put agents to work on the close. They can execute multi-step accounting workflows, from bank reconciliations and accruals to flux analysis, which is the study of changes in balances between periods. Humans review and approve the work.

**If the task is a question,** ask it. The listing calls this "instant financial intelligence": a user asks about revenue, cash, spend or balances, and agents investigate using live general ledger data and source transactions. The general ledger is the company's main record of accounts.

**If the task repeats,** delegate it to Aura Flow. The user describes the accounting process in plain English, Aura Flow executes it on schedule, and every step is logged.

**If the output is meant for the board,** have agents generate the reporting. They can produce financial statements, investigate variances, and explain what changed and why. The listing says that every number is traceable to the ledger.

Each path comes with its own stated check or basis: review and approval for close workflows, live ledger data and source transactions for questions, a step-by-step log for Aura Flow, and traceable numbers for reports.